# Troubleshooting: a custom skill has no ID to put in the agent definition

**Applies to:** Claude Managed Agents (beta, header `managed-agents-2026-04-01`), Python SDK.

**Symptom.** You wrote a skill, meaning a folder of instructions that gives an agent expertise in one domain. While filling in the agent's `skills` array, you can't tell what belongs in `skill_id`.

**Check 1: is it a pre-built skill?** For PowerPoint, Excel, Word or PDF work, Anthropic supplies `pptx`, `xlsx`, `docx` and `pdf`. Every workspace already has them, so there is nothing to create. Set `type` to `anthropic` and use the short name as `skill_id`.

**Check 2: is the folder a valid skill?** A custom skill is a directory with a `SKILL.md` file and whatever supporting files it needs. It can be uploaded as one zip archive or as individual files.

**Check 3: which API did you upload to?** Skill bundles don't pass through the Files API. They go straight to the Skills API, and the act of creating the skill there produces the `skill_*` ID.

**Fix.** Create the skill from the local directory and read the ID from the result:

```python
import anthropic
from anthropic.lib import files_from_dir

client = anthropic.Anthropic()

skill = client.skills.create(
    files=files_from_dir("example_skill"),
)

print(f"Created skill: {skill.id}")
print(f"Latest version: {skill.latest_version_id}")
```

Put the value of `skill.id` in `skill_id` and set `type` to `custom`, the value for skills authored in your workspace. The object also carries `latest_version_id`, which the last line prints.

**Exception.** These steps don't apply on Amazon Bedrock, where agents get skills from folders and the Skills API isn't used.